**Auto-fix and auto-merge in Claude Code on desktop**

Auto-fix and auto-merge are two options for GitHub pull requests (PRs) in Claude Code on desktop, announced by Anthropic on February 20, 2026. Each one takes effect when the user enables it. With auto-fix on, Claude automatically attempts to fix any failures it detects in CI, the continuous integration checks that run on the PR. With auto-merge on, Claude also attempts to merge the PR once all checks pass. Anthropic describes both actions as attempts.